An internal help desk bot for a furniture retailer answers from company manuals and never needs to search online. Still, its developer can't save it: the `400` error closes with `web_search is turned off`.

On a self-hosted Claude Managed Agents server, a message that ends with such a phrase means that web tools are off. The developer can turn web tools on for the server. For a bot that doesn't search, the other fix suits better, which is to put this setting in the agent's entry for that tool:

```json
"enabled": false
```

A different ending calls for a different repair. When the message names a domain that isn't allowed, or a maximum content size, the agent exceeds the server's limits on what agents can read. The developer then updates the agent to stay inside those limits.